**Claude Fable 5.1 and Claude Mythos 5.1 system card**

Anthropic's `claude-fable-5-1-mythos-5-1-system-card` page, at https://www.anthropic.com/claude-fable-5-1-mythos-5-1-system-card, reports safety evaluations and deployment decisions. Its scope is two models together: Claude Fable 5.1 and Claude Mythos 5.1. Claude Mythos 5.1 (Claude API model ID `claude-mythos-5-1`) is the same model as Claude Fable 5.1, with the same specifications and pricing, but it is available only to organizations verified through Anthropic's verification programs. Readers interested in either model consult this shared card.